A wealth advisor has a few minutes before a client meeting and will read only the front of an analyst's earnings note. What should be there? The formatting rules of the earnings-analysis skill, in the earnings-reviewer plugin of Anthropic's financial-services repository, list four requirements for page 1 of the earnings update report.

The rating must be clear, in wording such as MAINTAIN OUTPERFORM or RAISE TO BUY. The updated price target must be prominently displayed. A summary table must show old and new estimates. And the page carries 3-4 paragraph-length bullets that begin with the ■ character. On a report that follows these rules, the advisor finds the rating action, the target, the estimate changes and the written explanation without turning the page. The repository states that its agents draft work product for review by a qualified professional and do not make investment recommendations.